# Obtaining and Initializing Zoom Contact Center Services on Android

The partner-built Zoom plugin in the GitHub repository anthropics/knowledge-work-plugins is a Claude plugin for planning, building and debugging Zoom integrations. Its Contact Center skill includes an example file of Android service patterns, at `partner-built/zoom-plugin/skills/contact-center/android/examples/service-patterns.md`. The file gives Kotlin code for four Zoom Contact Center patterns: chat, video, scheduled callback and cleanup.

The first three patterns share an opening shape. Each one asks the `ZoomCCInterface` entry point for a service object, and each service has its own getter. Chat comes from `getZoomCCChatService()`, video from `getZoomCCVideoService()` and scheduled callback from `getZoomCCScheduledCallbackService()`.

Once a service is in hand, the code initializes it by passing a `ZoomCCItem` to `service.init(...)`. A `ZoomCCItem` is the configuration value for the service, and in these examples it holds three fields: an identifier, an `sdkType` and a `serverType`. The `sdkType` is `ZoomCCIInterfaceType.CHAT`, `ZoomCCIInterfaceType.VIDEO` or `ZoomCCIInterfaceType.SCHEDULED_CALLBACK`, matching the service. The `serverType` is `CCServerType.CCServerWWW` in all three examples.

```kotlin
val service = ZoomCCInterface.getZoomCCChatService()
service.init(
    ZoomCCItem(
        entryId = chatEntryId,
        sdkType = ZoomCCIInterfaceType.CHAT,
        serverType = CCServerType.CCServerWWW
    )
)
```

The identifier is the field whose name changes between services. Chat and video both use `entryId`, written as `entryId = chatEntryId` for chat and `entryId = videoEntryId` for video. The scheduled callback service uses `apiKey` in that position, written as `apiKey = callbackApiKey`. A developer who adapts the chat code above for scheduled callback therefore changes the getter, the `sdkType` value and the name of the identifier parameter, while the `serverType` line stays as it is.